A `requires_action` stop reason on a Claude Managed Agents (beta) session can point to a custom tool, one your own code runs, that nobody is serving. A self-hosted sandbox worker responds only to tools registered with it. When the agent declares a tool that neither a worker nor a client serves, the session pauses with this stop reason. The pause lasts until something posts the tool's result.